colorize-photos is the skill included in the Colorize Photos plugin on the Claude marketplace. Its description says to use it whenever the person asks for a colorized photo. Example requests given in that description are "colorize old photos", "colorize black and white photos" and "photo colorizer". The skill hands the result back as a finished file.